**Bringing a new plugin into a live TypeScript session**

Sometimes an agent session is under way when another Claude Code plugin turns out to be needed. From v0.3.301 of the TypeScript Claude Agent SDK onward, it can join that session. The application keeps the `Query` object it got from `query()`, describes the new directory as `{ type: "local", path }` using an absolute path, and calls `reloadPlugins()` on the object. The directory entries go in that call's `addPlugins` option.